**Q: Can I build a crash-rate alert on `rate()` of the failed-sessions counter for Claude Code self-hosted runners?**

It depends on how long your runners live, so treat `claude_code_self_hosted_runner_sessions_failed_total` as best effort. Real crashes after the session's child process spawns do increment it. On runners that outlive their sessions, with `--drain-grace-sec` above `0`, `rate()` over it is meaningful.

A one-shot environment (`--capacity 1` with the default `--drain-grace-sec 0`) is different. The runner exits moments after its session ends, and a Prometheus scrape every 15 to 60 seconds rarely catches the increment. Any non-zero value you do see there is worth investigating. Failures before spawn, such as a checkout hook failure, appear only in `session_init_errors_total`. Claude Code self-hosted environments are in public beta on Team and Enterprise plans.